**Our Claude Opus 4.6 config caps thinking at a token count and tunes sampling. A coworker says both are harmless leftovers on Claude Opus 5.6. Is he right?**

He's mistaken: Claude Opus 5.6 rejects thinking budgets and sampling parameters. For Messages API code coming from Claude Opus 4.6, 4.5, or 4.1, replace the thinking budget with an effort level and delete the sampling parameters. `medium` is the recommended effort level to start from while you compare quality, cost, and latency on your own tasks.

Those three starting models share one more step that depends on your platform. If you call the model through Claude Models on Google Cloud (Google managed), use a global or multi-region endpoint for Claude Opus 5.6.